**Q: My intake notes don't have the date my client entered the country. Will the legal-clinic draft skill put in a reasonable estimate so the document reads cleanly?**

No. The draft skill in Anthropic's legal-clinic plugin (claude-for-legal repository) tells Claude never to guess a missing required fact. In its fact-gathering step, Claude reads the intake summary or case notes and checks each fact the document needs: whether it is there, and where it comes from (intake, a client document, or still to be obtained).

A gap is marked with a flag. The skill's own example matches your situation:

```
[FACT NEEDED: client's entry date — get from I-94 or ask client]
```